A tool written by a school's IT administrator asks teachers to confirm before archiving a class roster. It works in the app she tested it in, but in a colleague's app it fails with an error where she expected the question to be skipped or shown as plain text.

Her tool relies on elicitation, the MCP (Model Context Protocol) feature that lets a server pause a tool call and show the user a native form. According to the elicitation reference of the `build-mcp-server` skill in Anthropic's `mcp-server-dev` plugin, the SDK throws `CapabilityNotSupported` if the client doesn't advertise elicitation, and no graceful degradation is built in. The reference says a server must check and have a fallback. In TypeScript the check reads `server.getClientCapabilities()` and tests `caps?.elicitation`. In Python with fastmcp, the tool catches `CapabilityNotSupported` and returns fallback text.